**One helpdesk bot, several clouds**

A vendor sells an IT helpdesk assistant that customers run on the cloud of their choice. Long troubleshooting chats need trimming without stalling the employee, and the team asks whether one approach can serve every deployment.

Background compaction summarizes older messages while the conversation carries on, then swaps the summary in. It is in beta through the Messages API, with the `compact-2026-09-04` beta, on these platforms:

- Claude API
- Amazon Bedrock
- Amazon Bedrock (bedrock-runtime)
- Claude Platform on AWS
- Claude Models on Google Cloud (Google managed)
- Microsoft Foundry, hosted on Anthropic or hosted on Azure

Each platform has its own roster of supported models, so the team must check the model per deployment. Claude Opus 5.6, for instance, is supported on the Claude API but not listed for Microsoft Foundry (hosted on Azure), while Claude Opus 5.5 appears on every platform above.